Seven days is the minimum notice that a prospective attendee gets, because the calendar entry for each meeting goes out at least that far in advance. Everyone may attend, and both the Code of Conduct and the Antitrust Policy of the Model Context Protocol (MCP) community are in force. These terms cover meetings of the Financial Services Interest Group, also called FSIG.